The log message `sealed under a different encryption key` can appear during a rollback or a restore of self-hosted Claude Managed Agents. To clear it, supply the old server with the keys from your encryption key rotation and then start that server again. Where the keys go depends on how you deploy. A Kubernetes installation takes them in the `cma-server-keys` Secret, and a Docker Compose installation takes them in the old `.env` file.